**What `get_prompt` returns**

The `get_prompt` method of a Python Model Context Protocol (MCP) client returns messages, taken from the `messages` field of the session's result. Those messages form a conversation that is ready to be fed directly into Claude, with the arguments the client passed already interpolated into the prompt text.

```python
async def get_prompt(self, prompt_name, args: dict[str, str]):
    result = await self.session().get_prompt(prompt_name, args)
    return result.messages
```